An architecture practice builds its own job-costing tool. The developer's backlog has four requests: pass Claude costs on to each job number, rank the priciest claude.ai projects, pull figures for just one job, and feed everything into the tool's database.

All four fit one feature: Usage and Cost Analytics API reports by project and project tag, in beta (header `analytics-usage-cost-2026-08-24`) for Claude Enterprise organizations only. A project tag is a key and value that the practice puts on a claude.ai project, so it can carry a cost center, a client-matter number or another code.

Grouping by the tag supports charging work back to a code. Grouping by project shows which projects cost the most. A report can also give the numbers for only one project or one code. And because the rows come from an API, the developer can load each project's usage and cost into the practice's own systems.